A library's book-recommendation bot is being tested from Kwame's laptop with the `ant` CLI, the command-line tool for the Claude API. He edited his saved sign-in, which the CLI calls a profile, so that it names the branch's new workspace. The resources the CLI returned afterward still belonged to the old one.

That result is expected. Setting `workspace_id` on a profile records the target workspace in the profile config and does nothing to credentials issued earlier. A token from an interactive sign-in is scoped to the workspace it was minted for, and the CLI sees only that workspace's resources. The old token stays bound until Kwame runs `ant auth login` again under the profile:

```bash
ant auth login --profile library
ant auth status
```

The `(active)` row under Workspace in the status output shows which workspace the active token is scoped to.